Kofi, an operations analyst at a bicycle manufacturer, wants Claude to know his company's name, how often reports go out and who approves what. The Operations plugin from anthropics/knowledge-work-plugins is personalized through a local settings file that he creates at `operations/.claude/settings.local.json`. The README's template looks like this:

```json
{
  "company": "Your Company",
  "team": "Operations",
  "reportingCadence": "weekly",
  "approvalChain": ["Manager", "Director", "VP"],
  "complianceFrameworks": ["SOC 2", "ISO 27001"],
  "fiscalYearStart": "January"
}
```

It has six keys. `company`, `team`, `reportingCadence` and `fiscalYearStart` hold single strings in the template, while `approvalChain` and `complianceFrameworks` hold lists. Kofi replaces the sample values with his own. Should he skip the file, the plugin asks him for this information interactively, as it does whenever the information is not configured.